Thinking titles are the Claude API feature for showing a short status line while Claude thinks, that is, while it works through a problem before answering. They serve a different purpose from thinking summaries, which are readable accounts of the reasoning. A summary can be displayed in a stream, but on Claude Opus 5.6 and Claude Sonnet 5.6 it arrives after the reasoning has ended.